**The tool call test before revoking an MCP tunnel CA**

A tool call test is what each install of a Claude Enterprise MCP tunnel must pass, on the certificate authority (CA) that stays, before another CA is revoked. No CA replacement may be under way either; one that stopped at the limit of two CAs isn't under way. An install needs no test if its CA is revoked or expired or it serves no requests, but its CA stays on your in-use list. Research preview tunnels need release 3.0.0 or later.